`--permission-mode auto` is passed in `claude_args` by every workflow step in anthropics/claude-agent-sdk-python that runs the Claude Code action. That covers steps with `uses: anthropics/claude-code-action` and local actions with a `claude_args` input. With the flag set, a tool call that needs permission and that the allowed tools do not cover runs only if Claude Code's safety review passes it. The repository's CLAUDE.md adds two rules: allow only the tools the job needs, and keep any `--disallowedTools` list a step has.